**Q: I heard I can run the Chat SDK × Managed Agents quickstart locally without pasting an API key into `.env`. True?**

A: Yes. Local Anthropic auth works in either of two ways. One is to uncomment and fill in `ANTHROPIC_API_KEY` in `.env`. The other is to log in once from the command line and leave the key out, because the SDK discovers CLI credentials:

```bash
ant auth login
```

Whichever you choose, pay attention to the organization you authenticate with. Token previews, the feature that streams a reply as it is being written, are part of the 2026-07-01 Managed Agents update, so use an organization that has that update.